Each release of the Claude Agent SDK for Python puts several artifacts on PyPI: a source distribution, plus wheels built specifically for macOS, Linux and Windows. Every one of those wheels carries the Claude Code CLI at the version chosen when the release was triggered. Building and publishing them is the job of the GitHub Actions release workflow, `.github/workflows/publish.yml`.